Mei shows reviewer feedback to editors at a trade magazine, and they keep scrolling past the same stock sentences to reach the substance.

Her app uses Outcomes in Claude Managed Agents (beta), where a grader agent's feedback arrives as `explanation` on the `span.outcome_evaluation_end` event. The server wraps that text in boilerplate: an opening that begins "An independent grader found", a per-criterion marker of "(met)", "(partially met)" or "(not met)", and a trailer beginning "Please revise your work". The Claude Cookbook removes the wrapper and trailer in Python with `re.sub`:

```python
import re

def render_feedback(fb: str):
    s = re.sub(
        r"^An independent grader found.*?:\n\n- .*?\((?:partially |not )?met\): ",
        "",
        fb,
        count=1,
        flags=re.S,
    )
    s = re.sub(r"\n\nPlease revise your work.*$", "", s, flags=re.S)
    print(s)
```

Calling `render_feedback(ev.explanation)` prints the grader's own findings. The first substitution uses `count=1`, so it strips one wrapper at the start.